On Monday a developer at a wedding venue added a date-availability tool to the booking agent and planned to ship the code behind it on Friday. By Tuesday, conversations were freezing whenever a couple asked about open Saturdays, even though the worker process looked healthy.

This is the expected outcome in Claude Managed Agents (beta). The availability check is a custom tool, run by the venue's own code, and a self-hosted sandbox worker answers only the tools registered with it. When a tool is declared on the agent and no worker or client serves it, the session pauses with a `requires_action` stop reason. It remains paused until something posts the result, a `user.custom_tool_result` matching the agent's `agent.custom_tool_use` event.

The remedy is to register the implementation with the worker under the declared name, or to have another client post the results.